# Design note: a resource picker for an MCP host application

This note covers a list view in which users choose Model Context Protocol (MCP) resources as context for a language model. It assumes specification version 2026-07-28.

**Fields available per row.** A resource definition supplies `uri`, the unique identifier, and `name`. The rest is optional, so the picker has to cope with gaps: `title` is a human-readable name meant for display, `icons` is an array intended for user interfaces, `size` gives the size in bytes, and `description`, `mimeType` and `annotations` complete the list.

**Hints from annotations.** Resources, resource templates and content blocks can all carry optional annotations, which are hints to clients about using or displaying the resource. There are three, and each suits one feature of the picker.

- *Filtering by audience.* The `audience` array names who the resource is intended for. Only `"user"` and `"assistant"` are valid, and a resource marked `["user", "assistant"]` is useful for both.
- *Choosing what goes into context.* `priority` expresses importance as a number between 0.0 and 1.0. The top of the range, 1, means most important and effectively required. The bottom, 0, means least important and entirely optional. The picker can rank candidates on this value.
- *Showing and sorting by recency.* `lastModified` records when the resource was last modified, as an ISO 8601 timestamp such as `"2025-01-12T15:00:58Z"`. The picker can display it beside each row and offer a sort by most recent change.

MCP does not mandate any particular interaction model for resources, so the layout itself is the host application's choice.